**An MCP server and its toolset leave a session together**

An MCP (Model Context Protocol) server and its toolset must be removed in one and the same update when you take that server out of a session on self-hosted Claude Managed Agents 0.20.0. Making only one of the two changes returns a `400` error. The failed update also leaves the agent's access in place. Clients written for 0.18.0 should be checked for this before the upgrade.